Anthropic's internal agentic-coding benchmark compares Claude Opus 5.5 and Claude Fable 5.2 with both set to `medium` effort. Opus 5.5, for which `medium` is the default, scored 86.6% at $0.84 USD per attempt. Fable 5.2 scored 88.9% at $1.34 USD per attempt, and that score comes from a single run. The costs on this benchmark are stated per attempt, not per solved task.